Sometimes a client of Claude Managed Agents on Amazon Bedrock (beta) has to hold a custom tool call, however long the wait and even if it never ends. The go-ahead is the call's id appearing in `stop_reason.event_ids` of a `session.status_idle` event. Running earlier is wrong because the server might have refused the call without showing a decision. This applies to custom tool use events that arrive with no `evaluated_permission` field.